A division-by-zero crash stops a water utility's nightly script, which ranks staff by how much of their Claude Enterprise cap is gone. The script assumed every cap is a positive number.

Rows from `GET /v1/organizations/spend_limits/effective` in the Spend Limits API use `amount` in three ways. A positive value is the cap, `null` means unlimited, and `"0"` means included usage only. Divide `period_to_date_spend` by `amount` only in the first case, and count `"0"` as already at the limit:

```python
from decimal import Decimal

def near_cap(effective_limit):
    if effective_limit.amount is None:
        return False  # unlimited
    cap = Decimal(effective_limit.amount)
    if cap == 0:
        return True  # included usage only
    return Decimal(effective_limit.period_to_date_spend) / cap >= Decimal("0.8")
```

The function takes Python SDK rows from `client.beta.organization.spend_limits.effective.list`, which needs an Enterprise Admin API key with `read:spend_limits` and a Claude Enterprise organization.